**`defer_loading`: two mistakes to avoid**

`defer_loading` is the Claude API tool setting that keeps a tool out of Claude's context until something refers to it. The first mistake is toggling it in a running conversation. Switching it on or off counts as changing `tools`, and on models with preserved thinking such a change can invalidate later thinking, fail the prefix check and return a 400 error. The second mistake is setting it to `true` on the whole tool list. Leave one tool or more undeferred, or the request can get a 400 error that names `defer_loading`.